**Planning a smooth SSO transition for Claude or Claude Console**

A smooth transition to single sign-on (SSO) in a Claude or Claude Console organization depends on planning done before implementation. Three recommended measures cover timing, support and access:

- Schedule the SSO implementation during a time that minimizes disruption.
- Make sure the IT team is prepared to support employees through the transition.
- Put a clear process in place for granting access to authorized users.